**`tools` and `toolChoice` params on `sampling/createMessage` (MCP SEP-1577)**

`tools` and `toolChoice` are optional params that SEP-1577 added to `CreateMessageRequest`, the request a Model Context Protocol (MCP) server sends to get a model message through the client. `tools` is an array of the already existing MCP `Tool` type. `toolChoice` uses a new `ToolChoice` interface with one optional field, `mode`. SEP-1577 dates from 2025-09-30 and has Final status; it records the accepted design, while the current specification holds the binding requirements.

```typescript
params: {
  ...
  tools?: Tool[]
  toolChoice?: ToolChoice
};

interface ToolChoice {
  mode?: "auto" | "required" | "none";
}
```